`vault_credential.refresh_failed` is a webhook event in Claude Managed Agents (beta) that concerns `mcp_oauth` credentials, the OAuth credentials for MCP servers stored in a vault. Credentials are re-resolved periodically, and for this type re-resolution also refreshes the access token if it has expired. The event is emitted when the credential cannot be refreshed, either because the refresh token is invalid or because the OAuth server returned an irrecoverable error.